Who in the company benefits most from Claude Code, and do the numbers support wider use? Both questions call for measured figures like `num_sessions`, `commits_by_claude_code`, and `pull_requests_by_claude_code` per user or API key. Answering the first is called adoption monitoring, and answering the second is ROI justification. The Claude Code Analytics API provides the daily metrics for each, limited to Claude Code usage on the Claude API.